**Is this `wrkspc_` ID my default workspace?**

*Header on my Claude API response says `anthropic-workspace-id: wrkspc_01JwQvzr7rXLA5AGx3HKfFUJ`. Default or one we created? How to check in code?*

Send the ID to Get Workspace, the Admin API endpoint that retrieves one workspace, and authenticate with an Admin API key. Then look at the name in the result. If it is your organization's default workspace, the response contains `"name": "Default"`.

Every organization has a default workspace, and it has a `wrkspc_` ID like the workspaces you create yourself, so the prefix doesn't set it apart. Its name is also fixed, because the default workspace cannot be renamed.